**Worked example: registering for encryption key events in Python**

A team uses customer-managed encryption keys on the Claude API and wants to hear when a key fails and when it works again. Organization webhooks, in beta, cover this with the event types `external_key.failed` and `external_key.recovered`. With an Admin API key in `ANTHROPIC_API_KEY`, the team creates an endpoint through the Python SDK:

```python
import anthropic

client = anthropic.Anthropic()

endpoint = client.beta.organization.webhooks.create(
    url="https://example.com/anthropic-webhooks",
    name="Key health",
    enabled_events=[
        "external_key.failed",
        "external_key.recovered",
    ],
)

print(endpoint.id)
```

No beta header appears in the code because the SDK sends `anthropic-beta: webhooks-2026-10-07` itself, as the CLI does. A hand-written HTTP request under `/v1/organizations/webhooks` would need it every time.

The response holds the new endpoint together with its `signing_secret`. The team stores that value securely, since only create and replace-secret responses include it. Their receiver needs it: deliveries follow Standard Webhooks and arrive with `webhook-id`, `webhook-timestamp`, and `webhook-signature` headers, and the receiver passes the secret to a Standard Webhooks library to verify each signature before acting on the event.

The team could also have listed `user_profile.enforcement_action_opened` and `user_profile.enforcement_action_resolved`. Registration accepts both types, but Anthropic does not send them.

A teammate holding the `admin` organization role could have set up the same endpoint without code. The **Organization** tab of the Claude Console's Webhooks page (platform.claude.com/settings/webhooks) manages endpoints for encryption key events and customer-owned storage events. It displays the signing secret a single time, on creation or when the secret is replaced.